New campaigns that start in a paused state are the reason one Claude marketplace listing gives for its claim that nothing goes live without the user. Under this arrangement, strategy is set by the user, and the moves need the user's approval. The paid search plugin that works this way, on Google Ads and Microsoft Advertising (Bing Ads), is Adspirer Search Ads.